A restaurant group's part-time recruiter and its general manager keep covering the same ground in their separate conversations with applicants. The sample interview guide in the worked example of the job-post-builder skill, from Anthropic's Small Business plugin, gives the first two rounds different jobs.

Stage 1, the recruiter screen, assesses communication, baseline fit and logistics. Its questions focus on the candidate's career narrative and on compensation, start date and remote setup. Stage 2, the hiring manager deep-dive, goes into the substance of the role through 5–6 behavioral questions, each with 2–3 follow-up probes. For the made-up Senior Product Manager hire in the example, that stage covers roadmap ownership, payments context and prioritization under constraints. Those topics belong to the sample role, so the restaurant pair would look to the example for its division of labor between the rounds.